To look up the block that a Claude Enterprise organization has on a single directory connector, send a GET request to `/v1/organizations/connector_request_blocks/{directory_connector_id}`, with the connector's directory ID in the path. The result is the organization's Connector Request Block, which keeps members from requesting that connector. This operation is named Get Connector Request Block. It belongs to the beta Connectors API in the Claude API, requires `anthropic-beta: ce-connectors-2026-09-16`, and is unavailable to Claude Platform (Claude Console) organizations or those with HIPAA readiness enabled.